**Q: Am I right that FullEnrich's "Waterfall Enrichment" checks outside data vendors one after another, not all at once?**

Yes, that is how FullEnrich describes it on its Claude marketplace listing. Waterfall Enrichment queries third-party contact-data providers in sequence. Which providers take part depends on the customer, because the lookup uses the customer's configured provider selection.

FullEnrich names ContactOut, Wiza and Hunter as published examples of these providers. They are given as examples, so the three names should not be read as the full roster or as a fixed set that every customer uses. FullEnrich is the Claude plugin for finding B2B contacts and companies and enriching selected contacts with work emails and phone numbers.